**Q: Tags like FIC-101 and LAH-301. Does the Timebase Historian plugin know that naming scheme?**

It has a skill for exactly that. The tag-naming skill in the Timebase Historian plugin, listed in the Claude marketplace, reads and writes Timebase Historian tag names using industrial ISA conventions. Names such as FIC-101, TT-205 and LAH-301 follow ISA-5.1 instrument identification, which is one of the conventions the skill covers. The other is the equipment hierarchy of ISA-95 and ISA-88. Because tag-naming both reads and writes names, it applies to interpreting an existing tag name as well as composing a new one.